At the end of a status update on an international expansion project, the user learns three things: the number of items closed, the number still open and the top open item, labelled as the next priority. Claude reports these after writing the revised tracker file. This closing confirmation is the final instruction in `expansion-update`, a skill in the employment-legal plugin of Anthropic's claude-for-legal GitHub repository.